**One of our users is on perpetual Office 2019 on Windows. How do I open devtools for the Claude add-in there, and why might the picker show nothing?**

If that machine uses the IE11/Trident engine, as legacy Office 2019/2021 perpetual can, the claude-for-msft-365-install plugin's debug command says to run IEChooser from an admin PowerShell:

```powershell
& "C:\Windows\SysWOW64\F12\IEChooser.exe"
```

Then pick the Claude Office add-in's page from the list. An empty list means the task pane isn't open yet. Open the add-in's task pane first, then refresh IEChooser.